To make an allowance last in Claude for Government, a user completes lengthy work in a single sitting and opens a new conversation for any unrelated task. The same applies when returning from a break: if the earlier messages no longer matter, a fresh conversation is the better choice, since the first message back in a lengthy thread can consume much more. The reason is that every message sent has Claude reread the conversation, so allowance goes more quickly in long conversations.